`inline`, `skills-dir`, `synced`, and `builtin` are reserved origin names in Claude Code. An origin is the part after `@` in a plugin id such as `<name>@<origin>`, and it shows where Claude Code found the plugin. A marketplace's name fills that same position for plugins installed from it. Because these four words are reserved, no plugin marketplace can be given any of them as its name.